**Using a Hotmail or Outlook.com address with Claude**

People whose mail lives at Hotmail, Outlook.com, Live or MSN can give Claude access to their Outlook and OneDrive without involving any administrator. It takes a Free, Pro, Max or Ultra plan; on Team or Enterprise the choice doesn't appear. The route is Claude's Microsoft 365 connector, connected with a personal Microsoft account.